Writing a plugin's installation setting through the beta namespace of the Anthropic TypeScript SDK requires the method `update` from version 1.21.0, released on 2026-12-14. It was previously called `set`, and the new name matches the non-beta method. The rename came with support for plugins and plugin marketplaces outside beta. Since the API stopped requiring it, the `ce-plugins-2026-09-01` header was also dropped from requests made by the beta plugins methods.